Boards are named in three tools of an Adobe plugin in the Claude marketplace: `boards_create_new_board`, `boards_add_items_to_board`, and `create_firefly_board`. Acrobat is named in two more, `acrobat_proxy` and `acrobat_readonly_proxy`. Four further tools are `adobe_mandatory_init`, `animate_design`, `change_background_color`, and `convert_pdf_to_indd`. These nine, together with a set of asset tools prefixed `asset_`, are among the tools listed for Adobe for Claude.